**Organization settings > Requests**

**Organization settings > Requests** is where an Owner of a Claude Team or Enterprise organization reviews a member's request to publish a skill or plugin. The Owner opens the request, selects **Approve**, and confirms. This step applies only if the organization requires review, meaning that **Publishing** is set to **Requires review**. Where the settings have one **Plugins & skills** page, the Owner uses that page's **Requests** tab instead.